**How the final enrollment target reaches the user**

The final enrollment target of a protocol drafted with the clinical-trial-protocol skill from anthropics/life-sciences is the total sample size after adjustment for dropout. The user is meant to see two messages around its calculation. The first, shown before the calculator runs, is headed "Calculating Sample Size". The second follows a successful run and lists the per-arm size (`n_per_arm`), the unadjusted total (`n_total`) and the dropout-adjusted total, noting that these go into Section 9.2 (Sample Size Determination). The value used as the enrollment target is `adjusted_n_total`.